A `cache_miss_reason` of `null` inside a non-null `diagnostics` object signals an unfinished comparison. Claude API cache diagnostics was still checking the request against the previous one at the moment the response was serialized, which can happen when the response starts very quickly.

```json
{"diagnostics": {"cache_miss_reason": null}}
```

The result says neither that the prompt changed nor that it stayed the same. It should be treated as inconclusive, and the developer should look at the result of the next turn.